Sensitivity label blocking (Enterprise plans) affects attachments in Claude for Outlook in two ways while the organization blocks at least one Microsoft Purview label. Claude cannot forward an email that has any attachment, and inline images count as attachments. Claude also does not read an attached PDF, or an attached Office file in a current format, when that file has a blocked label or a label Claude cannot read.